Error code `30308` appears on the Zoom-hosted agent desk used with the Zoom CoBrowse SDK, where an agent joins a customer's session by PIN. It means that the pincode is not found, and the desk shows it together with the message `Cobrowse code not found`. The Zoom plugin's cobrowse-sdk troubleshooting guide documents the error under the heading "Agent Desk Error `30308` (Pincode is not found)".